**Q: Where exactly does the org-wide CLAUDE.md for Claude Code go? Mixed fleet: Macs, Linux, a few Windows boxes.**

Each operating system has its own managed policy location for that file:

- macOS: `/Library/Application Support/ClaudeCode/CLAUDE.md`
- Linux and WSL: `/etc/claude-code/CLAUDE.md`
- Windows: `C:\Program Files\ClaudeCode\CLAUDE.md`

WSL shares the Linux path, `/etc/claude-code/CLAUDE.md`. Create the file with the instructions you want Claude Code to give Claude, then push it out to developer machines with your configuration management system. MDM, Group Policy, Ansible, and similar tools are all suitable. After deployment, the managed CLAUDE.md applies to all users on each machine, in any repository.